**`STATUS_INVALID_RTMS_SESSION_ID` and `STATUS_INVALID_MEDIA_TRANSCRIPT_SROUCE_LANGUAGE`**

`STATUS_INVALID_RTMS_SESSION_ID` is Zoom RTMS status code 40 and signals an invalid RTMS session ID. `STATUS_INVALID_MEDIA_TRANSCRIPT_SROUCE_LANGUAGE` is status code 43 and signals an invalid transcript source language. The second name is written with "SROUCE" rather than "SOURCE" in the status code table of the RTMS troubleshooting guide that ships with the Zoom plugin in Anthropic's knowledge-work-plugins repository.